**Q: As I understand it, a Project in Claude Cowork keeps my instructions and files around from one session to the next. Have I got that right?**

Yes. Projects in Claude Cowork group related tasks into their own workspace, and Anthropic's product guide names four things in that workspace that persist across sessions: files, context, instructions and memory. So your understanding covers two of the four, and context and memory carry over as well. When you start a later session in the same Project, those four things are still there for the related tasks grouped in it.